Innovation that is "practical, fast, and connected to results, not theory" is how one customer characterized working with IFS Nexus Black, adding that the company "understood our industry—they weren't trying to apply something generic." The speaker, quoted in Anthropic's customer story, was Badri Narasimhan, who serves William Grant & Sons as Chief Technology & Business Growth Officer. The distiller uses IFS Nexus Black's Resolve, which is built on Claude.